Analysis of a US trademark's §8 Declaration of Use in the IP Counsel plugin (`ip-legal`) depends on a trademark-only flag, `use_in_commerce`. Assets handled by a foreign associate or outside counsel are marked differently, by setting `agent_managed` to true. Classification goes in `classes`, which takes Nice classes for a trademark, CPC/IPC classes for a patent, and null for other asset types. All three fields belong to the asset entries in `portfolio.yaml`, the register of Anthropic's `/ip-legal:portfolio` skill in the claude-for-legal repository.